**`client.userProfiles` (Anthropic TypeScript SDK)**

`client.userProfiles` has five direct methods in the Anthropic TypeScript SDK. `create` (POST) and `list` (GET) use /v1/user_profiles. `retrieve` (GET), `update` (POST) and `delete` (DELETE) take a user profile ID first and use /v1/user_profiles/{user_profile_id}. A `UserProfile` comes back from `create`, `retrieve` and `update`; `list` returns a `UserProfilesPageCursor` and `delete` returns a `DeletedUserProfile`.

```ts
client.userProfiles.create({ ...params })
client.userProfiles.retrieve(userProfileID, { ...params })
client.userProfiles.update(userProfileID, { ...params })
client.userProfiles.list({ ...params })
client.userProfiles.delete(userProfileID, { ...params })
```